The runbook for a crossword app's hint generator says only "swap the key when SPIRE rotates." The service reaches the Claude API through Workload Identity Federation, and its federation issuer uses `inline` mode, where the JSON Web Key Set (JWKS) is registered with Anthropic directly. A single swap is the wrong procedure, because the change has two steps at two different times.

First, add the new signing key to the inline JWKS before workloads start presenting JWT-SVIDs (SPIRE's signed identity tokens) made with it. Second, wait until tokens signed with the superseded key have expired, and then remove that key.

The second step is a security matter: Anthropic trusts any stale key left in an inline JWKS indefinitely. The runbook should repeat both steps at every rotation, which by default follows the CA schedule (`ca_ttl`, 24 hours).